**Q: The setup wizard gave me manifest files for the Claude for Microsoft 365 add-in. First time doing this. Where do they go?**

They go in the Microsoft 365 Admin Center:

1. Go to Settings, Integrated apps, Upload custom apps.
2. Select "Office Add-in" as the app type and upload `manifest.xml`, which covers Excel, PowerPoint, and Word.
3. Choose who gets the add-in, either "Entire organization" or "Specific users/groups".
4. Accept permissions and finish deployment.

If you are also deploying Claude for Outlook, repeat the upload with `manifest-outlook.xml` as a second custom app.